Dr. Okafor is a clinical researcher who has never used an AI assistant. A bioinformatician down the hall recommended a Claude course, and she wonders whether it was written for programmers and will leave her behind.

It wasn't. AI Fluency for Scientists, a beta course on Claude Academy, is intended for working scientists in the life sciences, whether they work at the bench, computationally or in clinical research. It requires no AI experience. Dr. Okafor, her bioinformatician colleague and a bench technician all fall within its audience. She can start at academy.claude.com/courses/ai-fluency-for-scientists, where lessons take 2 to 7 minutes each and most are practical exercises in Claude.